Someone testing Anthropic's Claude for Financial Advisors plugin enters a client as "Isabel Vasquez", while CAISey, CAIS's assistant, lists a record as "Isabel R. Vasquez". The tester needs to know whether the two should count as the same name.

They should. When CAISey lists matching households and asks which one is meant, the plugin's file `providers/cais/ask-caisey.md` tells Claude to find the household it was handed among those listed, comparing names with six things set aside: case, spacing, punctuation, a leading "the", the word "household" and a middle initial. By that comparison "Isabel Vasquez" is "Isabel R. Vasquez", and "the Vasquez household" is "Vasquez Household". The same comparison applies when Claude checks the household named in CAISey's opening answer. If it leaves no listed household matching, or more than one, Claude is told to return `IDENTITY MISMATCH`.